Claude Design is a feature of Claude that lets a team create on-brand designs, prototypes, and interactive microsites by talking with Claude in a conversation. It is offered on six plans: Free, Pro, Max, Ultra, Team, and Enterprise. On Team and Enterprise plans, Claude Design is on by default.